# Ask the Platform Desk: "My Batch Is Listed, but the Results Won't Download"

*A reader writes:* Five weeks ago I submitted a data-analysis job to Claude's Message Batches API. The batch still appears when I look for it, yet I can't download its output. A colleague running requests in another Workspace doesn't see the batch either. Is something broken?

*The desk replies:* Both observations match how the Message Batches API is designed.

Start with the download. A Message Batch is a group of Messages requests processed asynchronously, and its results are available for 29 days after the batch is created. Five weeks is 35 days, so the window has closed. Past that point you can still view the batch, but its results are no longer available for download. The count begins at creation, so time spent processing comes out of the 29 days. That processing time has a limit of its own: a batch expires if it doesn't complete within 24 hours.

The 29-day figure also describes the feature's data handling. Batches require asynchronous storage with 29-day retention, and the Message Batches API is marked not eligible for zero data retention (ZDR).

As for your colleague, batches are scoped to a Workspace in the Claude Console. A request can view all the batches, with their results, that were created within the Workspace it runs in. Your batch belongs to the Workspace where you created it, so requests meant to view it should run there.

For the next job, download the results once processing has ended and store your own copy.